`BOControllerError_BO_LIST_IS_UPLOADING` is breakout room error code 4 in the Zoom Windows Meeting SDK, and it means that the BO list, where BO stands for breakout room, is being uploaded. The next value, `BOControllerError_UPLOAD_FAIL`, is code 5 and means that the upload of the BO list failed. Both appear in the error table of the Zoom plugin's breakout rooms example.